**Q: Human Resources plugin for Claude: can it explain company policies?**

Yes. Policy guidance is one of the uses shown on the plugin's listing in the Claude marketplace on claude.com. The example prompt is "Summarize our PTO policy and how it applies to part-time employees," where PTO stands for paid time off. That prompt asks for two things at once: a summary of the company's own policy, and an account of how the policy applies to one group of staff, part-time employees. The listing places policy guidance among the five areas of people operations that Human Resources streamlines, together with recruiting, onboarding, performance reviews and compensation analysis.